The Virtual Claude Workshop sets aside 45 minutes for attendees to build something for their own role. The work is hands-on and uses Claude, Claude for Excel and PowerPoint, and connectors across Google Workspace, Salesforce, Slack and Jira. Teams from Anthropic and Tenex are on the call to unblock anyone who gets stuck.